A veterinary clinic's assistant is meant to remember feeding charts, vaccine schedules and supplier lists between visits. The developer's first plan is to paste the clinic's whole 400KB handbook into a single saved note.

That plan runs into a size limit. In Claude Managed Agents (beta), a memory store is persistent storage that outlives a session, and each item in it, called a memory, is an individual text document of at most 100KB. The handbook therefore has to become several memories, such as one per chapter, each within the limit and each at its own `path`.

Memories sit beneath their store in the URL:

```
POST /v1/memory_stores/{memory_store_id}/memories
GET  /v1/memory_stores/{memory_store_id}/memories
```

The `POST` creates one memory and the `GET` lists them. Raw HTTP calls need `anthropic-beta: agent-memory-2026-07-22`, which the SDKs set automatically.